The form that a cooking-school franchise built for editing Claude's Slack guidance caps input by character count. A French chef's long draft, full of accented words, passes the form and is then refused on save.

That guidance is the instructions of a Claude Tag Bundle, changed by sending `instructions` (`Instructions` in C# and Go) to Update Bundle. The limit is 10,000 bytes of UTF-8, not 10,000 characters, and longer text returns `400`. A Python check should measure the encoded text:

```python
fits = len(text.encode("utf-8")) <= 10_000
```

Text that passes replaces the stored instructions exactly as sent. The API trims nothing, so stray spaces or blank lines around the chef's draft are stored unless the form strips them first. The Claude Tag API is in beta and available to Claude Enterprise organizations only.